**Do I need a lock or scheduler to stop two sessions from colliding on a shared memory store folder?**

Not if every session gets its own sandbox. The collision in self-hosted Claude Managed Agents comes from paths: a memory store mounts under `/mnt/memory/` at a location derived from its name, so two sessions attaching the same store on one host would need the identical directory. They can't mount it simultaneously, and the SDK worker `EnvironmentWorker` (Python, TypeScript or Go) refuses a work item whose store path is already occupied.

Starting a fresh container for each claimed work item removes the conflict automatically, since each session then has its own sandbox. Build that container around the SDK worker's `handle_item()`, because the `ant` CLI worker doesn't mount stores.